Daniel is writing a debugging console for an agent built on the Claude Agent SDK for Python. He wants a side panel that shows the reasoning text behind each step, and he has tried raising `effort` in the hope of getting it.

That option does a different job: `effort` trades latency and token cost for reasoning depth within each response. What Daniel needs concerns extended thinking, which produces `thinking` blocks in the agent's output. Whether his application receives the text of those blocks is decided by the `display` field on `ThinkingConfig`.

So he configures `display` on `ThinkingConfig` and fills the panel from the `thinking` blocks. A teammate building the same panel with the TypeScript SDK would use the same field, since `ThinkingConfig` has `display` in both languages.